The team behind a sales-outreach tool built on Claude Managed Agents gets a notification every time a session goes idle. Last week they added a branch to their handler for vault credentials that fail to refresh, yet that branch has never run.

The first thing to check is the subscription. A Managed Agents webhook endpoint, the HTTPS URL to which Anthropic POSTs state changes, subscribes to events per `data.type`. That field of the payload names the kind of event. An endpoint receives only the types it is subscribed to, so adding handler code does not cause new types to be delivered.

If this endpoint was set up with only `session.status_idled`, it will not be sent `vault_credential.refresh_failed`. Endpoints are managed in the Console under Manage -> Webhooks, and the team needs one subscribed to both types for both branches of the handler to receive events.